# Worked example: tracing a small Claude Desktop profile key by key

A Mac runs Claude Desktop 18.19841.0. Its user's local configuration sets `egressProxyPacUrl` and `configRecheckIntervalMinutes`. IT builds an MDM profile of app-behavior keys, the settings that can be managed without replacing the rest of the configuration.

**Step 1: the profile sets `autoUpdaterIdleRestartHours`.** The app reads that key from the profile and ignores every other source for it. Like `disableAutoUpdates`, `releaseChannel` and `autoUpdaterEnforcementHours`, it also makes the app take six keys from the profile alone: `disableAutoUpdates`, `releaseChannel`, `updateViaUpdatesHost`, `egressProxyUrl`, `egressProxyPacUrl` and `relaunchEnforcementHours`. The profile sets none of them, so each takes its default. The user's `egressProxyPacUrl` is now ignored.

**Step 2: IT adds `egressProxyUrl`.** The profile now supplies the proxy. This key's related keys are `egressProxyPacUrl` and `relaunchEnforcementHours`, both already claimed. The link to `egressProxyPacUrl` exists because a local value would otherwise take precedence over the profile's proxy; in reverse, `egressProxyPacUrl` claims `egressProxyUrl` and `relaunchEnforcementHours`.

**Step 3: IT adds `relaunchEnforcementHours` to replace the default.** A key added this way brings its own related keys. Here that is `configRecheckIntervalMinutes` (the pairing works in both directions), so the user's value is ignored and the default applies until the profile sets it.

**Step 4: IT adds `installedUpdateEnforcementHours` but leaves the value empty.** An empty value, or one that the app can't read, still counts. Claude Desktop ignores other sources for that key and for its related key, `installedUpdateEnforcementEnabled`.